**Worked Example: Checking a Draft Against the NIH/FDA Protocol Template**

Suppose a protocol writer has a draft for a Phase 3 registration trial and compares it with FDA-Clinical-Protocol-Template.md, the template in the clinical-trial-protocol skill of the anthropics/healthcare GitHub repository. Three draft sentences need work.

**Draft, 9.4.9:** "Exploratory analyses will be chosen later and may confirm efficacy."

The template rules out both halves. All planned exploratory analyses should be specified in the protocol, and such analyses cannot serve as confirmatory proof for registration trials. The writer lists each planned analysis and deletes the claim about confirmation.

**Draft, 10.1.1.2:** "Staff will obtain consent."

Consent Procedures and Documentation asks for more: how informed consent will be administered, any proposed waivers or alterations, and any special circumstances. It also asks for plans to obtain consent from speakers of languages other than English and procedures for surrogate consent when a person cannot consent on their own behalf. The writer adds a passage for each.

**Draft, 10.1.1.2:** "Consent is complete once the form is signed."

The template's example text, offered as a guide to customize, treats consent as a process that begins before the individual agrees to take part and continues throughout participation. The writer adapts it as follows. The investigator gives a verbal explanation of the study's purposes, procedures and potential risks, and of participants' rights, in terms the person can understand. Participants read the form, which the Institutional Review Board (IRB) has approved, and may ask questions before signing. They should also be able to think it over or talk with family or surrogates before agreeing.

According to the skill's README, generated protocols do not substitute for professional biostatistician review, FDA Pre-Submission meetings or legal review.